If Claude Science is turned on in Claude but isn't working in a particular conversation, check what kind of chat it is. The feature, which has Claude run Python, R, and shell commands in the cloud or on a computer, server, lab machine, or cluster of yours, doesn't work when the chat is an Incognito chat.